**A scraper that returns a different count each run**

A Python web scraper uses several threads, sometimes returns fewer results than expected, and gives inconsistent totals across runs. Asked to find the cause, Claude Sonnet 4.6 (`claude-sonnet-4-6`) points to `scrape_urls()` and names two list appends there that it considers unsafe across threads:

```python
self.failed_urls.append(result["url"])
self.results.append(result)
```

The first records URLs that failed, and the second records successful fetches. This exchange is Session 1 of the Claude Cookbook tutorial on the memory tool (May 22, 2025), the file-based feature through which Claude stores what it learns between conversations.